**Helm reported success, so my MCP tunnel works, right? I was about to close the ticket.**

Run one more check first. For an MCP tunnel installed with Anthropic's Helm chart (research preview on Claude Platform), verification is done end to end from Anthropic's side. Take a tunneled server URL of the form `https://<route>.<your-tunnel-domain>/<path>`, where `<route>` is a key from `gateway.config.routes` and `<path>` is what the upstream MCP server serves at, and use it in a Managed Agent session or a Messages API request.

Should that attempt fail, read the logs of the proxy container and the cloudflared container:

```bash
kubectl -n mcp-tunnel logs deploy/mcp-tunnel -c mcp-proxy
kubectl -n mcp-tunnel logs deploy/mcp-tunnel -c cloudflared
```